**When a first prompt scores 2.3 out of 10**

An average of 2.3 out of 10 and a pass rate of 0.0 percent over 50 test cases: those were the numbers for the naive meal plan prompt in Claude Academy's "Claude with Amazon Bedrock" course. The course tells learners not to be discouraged by results like these, since low scores for an initial prompt are expected in prompt evaluation. That first result serves as the baseline to improve from.